**Delete RBAC Group (Claude API, beta)**

Delete RBAC Group is the Claude API's beta endpoint for deleting an RBAC (role-based access control) Group, addressed by its `rbac_group_id`. It uses the `DELETE` method. Groups provisioned by an identity provider, meaning those with source type `"scim"`, cannot be deleted via the API while a directory is connected.

```http
DELETE /v1/organizations/rbac_groups/{rbac_group_id}
```